**Q: Reviewing our Claude API federation setup on Azure. What is the downside of raising `max_jwt_lifetime_seconds` to 86400, and what do we do if a token gets out?**

The cost is a longer exposure window. `max_jwt_lifetime_seconds` on the Anthropic federation issuer sets the token lifetime that the issuer accepts, so a higher value means a leaked Microsoft Entra token stays exchangeable for an Anthropic access token for longer. Managed identity workloads still need `86400`, because Azure issues their tokens with lifetimes of up to 24 hours.

If a token leaks, disable the federation rule, which is the resource that matches the token's claims. As a standing control, keep a tight match on the `oid` claim, the managed identity's object ID. That match limits which identities can exchange a token.